Halfway through setting up a climbing gym's membership-help agent, a developer needs a value he has never seen: the ID of the gym's Anthropic organization. His `main.tf` uses the Anthropic Terraform provider (in beta) and declares a variable for it:

```hcl
variable "organization_id" {
  type = string
}
```

The ID is available in two places. The Claude Console shows it on the Organization settings page, and the `ant` CLI prints it in the output of `ant auth status`.

To hand the value to Terraform, he exports it as `TF_VAR_organization_id` before running the Terraform commands, replacing the zeros with the real ID:

```bash
export TF_VAR_organization_id="00000000-0000-0000-0000-000000000000"

terraform init
terraform plan
terraform apply
```

The provider block picks the value up with `organization_id = var.organization_id`, which pins the configuration to the gym's organization.